Key dates is step 9 of the `/matter-intake` skill in the litigation-legal plugin (anthropics/claude-for-legal). It collects four kinds of date for a new matter. The first is the response deadline, such as for an answer, an objection or an opposition. The second is the next hearing or conference. The third is the statute of limitations cutoff, where one applies. The fourth covers any regulatory deadlines.